Some applications on the Claude API produce few thinking blocks in real use. Their request-building code might still rewrite earlier turns, but with little reasoning replayed, such edits seldom have anything to invalidate. A test on that traffic can come back clean without clearing the code. Write the outcome up as a finding about exposure, not as a pass: the traffic rarely meets the preserved-thinking check that ties thinking blocks to their conversation.